**GPU work on a cluster or when Claude Science code can't see the GPU**

Suppose you connected a Linux machine to Claude Science over SSH and the code fails to reach its GPU, or the machine is a cluster. Tell Claude to do the GPU work through plain SSH commands, which run as you without a sandbox. Outside those cases, Claude Science code itself can use the Linux machine's NVIDIA GPUs, provided the Claude desktop app is at version 19.9903 or later.